**Q: What's the better way to get JSON out of Claude Sonnet 5.5: ask for it in the prompt, or something else?**

Choose structured outputs wherever they are available. With that Claude API feature, you supply a schema and the response text comes back as JSON that conforms to it, so there is nothing to parse. Asking for JSON in the prompt is the fallback for cases where structured outputs can't be used.

The difference shows on tasks that take a few steps of reasoning. Given only a prompt request, Claude Sonnet 5.5 often writes its working in the text ahead of the JSON. With structured outputs the working can happen only in thinking, so use adaptive thinking for such tasks. Treat a `stop_reason` of `"max_tokens"` as a failure in both approaches.